**Q: Health check on an existing Pigment app. Can the Claude plugin do it?**

Yes, through a skill named auditing-a-pigment-application. It is one of the skills included in the Pigment plugin in the Claude marketplace, a plugin for analyzing business data and building planning models in a Pigment workspace. The listing classes it as an execution skill and says to use it when auditing, reviewing or health-checking a Pigment application. Three things are named in its coverage: a structured audit checklist, severity classification and the output format. A request to review an application and a request to health-check one both come under this same skill.